**Our team shrank and we're on an annual Claude Team plan. How do I cut our seat count, and do we get money back for the unused months?**

There's no prorated refund when you submit the change. The lower seat count starts at your next renewal, which for an annual plan is the annual renewal date. An Owner or Primary Owner schedules it like this:

1. Go to Organization settings > Organization and access.
2. Free the seats you're dropping, if needed, by removing or reassigning members.
3. Click "Manage" under Total seats, then "Add or change seats" in the Seat breakdown modal.
4. Click "-" beside the seat type to reduce.
5. Click "Next," check the confirmation box and click "Confirm & purchase."